When the material for a set of tasks already sits in a folder on the computer, that folder can serve as the context for a new classic project in Claude Cowork. Once the folder is picked, the remaining steps are giving the project a name, selecting a save location on the computer, writing instructions, attaching extra files if there are any, and clicking "Create". Among the project creation options, this one is labeled "Use an existing folder".